Read-only enforcement is one of the checks that the Claude for Manufacturing plugin's access ladder applies to a community MCP server at Tier 2. The ladder wants read-only "enforced at the credential," because a listing's "read-only" claim is not enforcement. In practice the server should be given a read-only account. Where listings contradict themselves about what the server can do, the evaluation assumes that it has write access.